Count the turns in a Claude API application that arrive after a pause. If the share is 1 in 20, Anthropic's measurements show roughly equal cost for either prompt cache lifetime. If it is 1 in 10, staying on the 5-minute default ran 54% higher. The setting that avoids the extra spend is the 1-hour cache duration, which does not affect quality. Its latency evidence, a cache still warm after a pause, comes from earlier models.